After upgrading his Python packages, a freelance developer noticed that the element lookup in Anthropic's browser automation example only ever matched literal words, with no error shown. The changelog of the browser-use-demo in the anthropics/claude-quickstarts repository explains this in an entry dated 9/29/26.

The `find` action in `browser_use_demo/tools/browser.py` called `messages.create()` with a `temperature` argument. According to the changelog, the `anthropic` SDK 1.0 and later no longer accepts it, so the call raised a `TypeError`. That error was swallowed, meaning it was caught without being surfaced, and `find` always fell back to plain text search. The fix removed the `temperature` argument from that `messages.create()` call. The developer should check his copy for the argument, and also for the retired model name `claude-3-5-sonnet-20241022`, which was replaced on the same date.